**My colleague's instructions say to fill in "Google OAuth client ID", but my Claude Desktop shows fields starting with "Vertex OAuth". Am I on the wrong screen?**

You're on the right screen with an older version. Before Claude Desktop 19.28495.1, the names of the **Google OAuth** fields in the **Vertex AI credentials** card start with **Vertex OAuth**; from that version on they start with **Google OAuth**. They are the fields for in-app Google sign-in when Claude Desktop on 3P connects to Google Cloud's Agent Platform (formerly Vertex AI), used with **Credential kind** set to **Interactive sign-in**. Put your client ID and client secret in the matching **Vertex OAuth** fields, and leave the scopes field empty if you want the default.